`loop do` with `runner.next_message` forms the error-checking loop for the Claude API's Ruby SDK tool runner (beta). It breaks when no message comes back, confirms that the last history entry has role `:user` and Array content, and tests each block for type `:tool_result` plus `:is_error`. The loop ends once `stop_reason` is anything other than `:tool_use`. `runner` comes from `client.beta.messages.tool_runner`.

```ruby
loop do
  message = runner.next_message
  break unless message

  tool_results = runner.params[:messages].last

  if tool_results && tool_results[:role] == :user && tool_results[:content].is_a?(Array)
    tool_results[:content].each do |block|
      if block[:type] == :tool_result && block[:is_error]
        raise "Tool failed: #{block[:content]}"
      end
    end
  end

  break if message.stop_reason != :tool_use
end
```